**Usage notes in the wrong field**

Devon wrote a careful paragraph explaining how his inventory server's tools fit together and stored it with the server's identifying details, as the `description` in `serverInfo`. He is puzzled that the paragraph appears to have no effect on which tools get called.

In Model Context Protocol (MCP) version 2026-07-28, that field has a different audience. The `description` in `serverInfo` is meant for display and logging, not for the model. Text that tells the model how to use the server as a whole belongs in `instructions`, a field of the server's `server/discover` result, which the AI application can add to the model's context.

Devon should keep a short, human-readable summary in `description` and move the usage paragraph to `instructions`. Even there, the model might not see or follow it, so any permission or limit the paragraph mentions also needs to be enforced in the server's code.